Isabel just received a new laptop and wants Claude to open pull requests for her again, both for a side project on GitHub and for her employer's GitHub Enterprise repositories. The machine has git but has never signed in to either.

Claude Code's `/ship` command opens a pull request for a finished change, and it needs a one-time sign-in to the code host. For GitHub, Isabel installs the GitHub CLI, version 2.63 or later, and runs this in her shell:

```bash
gh auth login
```

For GitHub Enterprise she adds the hostname option, replacing `<host>` with her company's host:

```bash
gh auth login --hostname <host>
```

She can then type `/ship` in a Claude Code session in her local clone. On GitHub, the command also requires Claude Code v2.1.333 or later and git 2.38 or later.